# Troubleshooting Claude Code: Stalled Streams, Wrong Regions and Overloaded Models

**A response stream on Vertex or Foundry aborts after going quiet.**
Claude Code 2.1.169 (June 8, 2026) restored a default idle timeout of 5 minutes on these two providers, so that a stalled stream aborted instead of hanging indefinitely. Setting an environment variable to zero opts out:

```bash
API_FORCE_IDLE_TIMEOUT=0 claude
```

**Claude Code on Amazon Bedrock is using an AWS region you did not expect.**
Check whether `AWS_REGION` is set. Version 2.1.172 (June 10, 2026) made Claude Code read the region from the `~/.aws` config files when that variable isn't set, which matched the precedence of the AWS SDK. Run `/status` in the session to see where the region came from.

**Work stops because the primary model is overloaded or unavailable.**
Configure fallbacks. The `fallbackModel` setting, added in version 2.1.166 (June 6, 2026), holds as many as three models, and Claude Code tries them in order. That release also made the `--fallback-model` flag apply to interactive sessions.

**An API error appeared at once even though a fallback model is configured.**
Look at the kind of error. Version 2.1.166 began retrying a turn a single time on the fallback model when the API rejected it with an unexpected non-retryable error. Four kinds of error were excluded from that retry and still surfaced immediately: auth errors, rate-limit errors, request-size errors and transport errors. An error from one of these groups appearing straight away is therefore the expected behavior.